## Decision guide: what to inspect when a Claude Code marketplace plugin fails

In a Claude Code marketplace, each plugin entry in `marketplace.json` has a `source` that states where the plugin is fetched from. When an entry misbehaves, the message you received and your Claude Code version decide where to look.

**The validator printed `Invalid string: must start with "./"`.**
The `source` is a relative path with no `./` at the front. Add the prefix, so that `tools/review` becomes `./tools/review`. The rule has two exceptions that `claude plugin validate` doesn't reject for this reason: `"."` and a bare name under `metadata.pluginRoot`.

**The validator printed `Invalid input`, and Claude Code is older than v2.1.285.**
Two readings are possible. Those versions used the generic `Invalid input` wording for a relative path that lacked `./`, so a path-style `source` may need only the prefix. If the `source` is an object, continue with the next case.

**The validator printed `Invalid input` on a source object.**
Start with the type name. A type that isn't among the plugin source types, such as the misspelling below, can't pass:

```json
{ "name": "review", "source": { "source": "githb" } }
```

If the type is spelled correctly and supported, examine the object's fields next.

**The validator printed no errors, yet the plugin doesn't load.**
Switch commands. Run `claude plugin list`, which displays a plugin that failed to load and prints the error with it. This covers load-time failures that fall outside what `claude plugin validate` catches.